**Telling students why a citation could not be checked**

An essay citation checker opens each link in a bibliography, but only on a school's list of reference sites. The developer wants the interface to say "outside the reference list" for those links and has been guessing from the agent's wording.

Claude Managed Agents reports this case directly. When the agent calls `web_fetch` on a URL that the tool's domain list (`allowed_domains` or `blocked_domains`) does not allow, the agent receives an error result. The session's `agent.tool_result` event has `is_error: true`, and its content names the error code `url_not_allowed`. The backend can watch for that pair and flag the citation.

`web_search` works differently: it omits results that its domain list does not allow. A search for an unlisted journal therefore returns only permitted results, and the flag has to be built on fetch results.